**Break share and first-break turn**

Break share and first-break turn form the baseline of a preserved-thinking migration on the Claude API. The first is the share of conversations with at least one prefix break, meaning an edit that invalidates later `thinking` blocks. The second is the turn at which each conversation first breaks. Both come from the same test slice and are recorded before any fix. An existing eval score for the current harness counts as a clean baseline only if those runs got no 400s from the check.